**Q: Quick way to print what has happened in a session?**

Claude Managed Agents, TypeScript. I have a session ID and want a small debugging script that logs event types and IDs, then exits. Is SSE the only route?

**A:** No, you can poll instead of streaming. `client.beta.sessions.events.list` takes the session ID, and the value it resolves to holds the events in its `data` property. Every event there has a `type` and an `id`:

```typescript
const events = await client.beta.sessions.events.list(session.id);
for (const event of events.data) {
  console.log(`${event.type}: ${event.id}`);
}
```

Notice that the loop runs over `events.data` with an ordinary `for...of`. The live alternative, `client.beta.sessions.events.stream(session.id)`, returns a stream that you read with `for await`.